Ending a particular work item in a self-hosted Claude Managed Agents environment is a control-plane action, and the call gives back `work.state`. Authenticate with `x-api-key` under the `managed-agents-2026-04-01` beta header, and issue the request from somewhere besides the worker host so that the agent's tool calls never gain access to an organization-scoped key. Three interfaces do the job: `client.beta.environments.work.stop(work_id, environment_id=)` in the SDK, `POST /v1/environments/{id}/work/{work_id}/stop` over REST, and this CLI command:

```bash
ant beta:environments:work stop
```